To get Claude's reasoning into the prompt cache, place a breakpoint somewhere after it. An agent on the Claude API might mark the tool result that follows Claude's thinking and tool call. When that request with the tool results is sent, the history is cached together with its thinking blocks. Marking the reasoning directly is not possible, because thinking blocks can't have `cache_control`.